**The 28-pixel padding step for images sent to Claude**

The padding step adds empty space along the bottom and right edges of an image until its width and height are both multiples of 28 pixels. Claude applies it to every image, including those that needed no resizing. A 924×1307 image grows to 924×1316, since 924 is already a multiple of 28 and 1307 is not. Claude perceives the padded image, but real content fills only the un-padded region. Coordinate conversions must therefore use the resized dimensions (924×1307); using the padded ones scales every coordinate by a small amount.